**Q: If I skip the reference PIA during privacy-legal setup, the other skills in the plugin get some signal about it, don't they?**

They do. When the reference PIA (privacy impact assessment) or the DPA (data processing agreement) template is skipped, the cold-start-interview skill of privacy-legal (anthropics/claude-for-legal) has Claude note `[POSITIONS UNTESTED]` in the practice profile so downstream skills know.

You also get a chance to close the gap first. Before writing the profile, Claude is instructed to list questions that were skipped or answered with placeholders, especially the three seed documents and DPA positions, then ask whether you want to fill them now and wait for your reply. The skill forbids silent gaps: each `[PLACEHOLDER]` should reflect your deliberate choice to skip, not a question that scrolled past.